**Marking the last cacheable block automatically**

If you want a cache_control marker on the final cacheable block of a request without locating that block by hand, the beta Messages API can place it for you. Put `cache_control` at the top level of the request body, beside parameters such as `model`, `max_tokens` and `messages`. The marker then lands on whichever cacheable block comes last in the request.